An API error about a schema's `"format"` can appear even though the Claude Java SDK raised no complaint while the request was being built. The API validates the structured outputs JSON schema remotely when the request arrives, and an unsupported `"format"` value can fail at that point. The earlier check in the SDK looks at constraint keywords only, not at the values given to them. That keyword-level check is called local validation, and passing it doesn't prove that every constraint value is acceptable.